**Q: How do I add a credential to a vault through the Claude API? I just need the endpoint.**

Send `POST /v1/vaults/{vault_id}/credentials`. The call belongs to the Claude API's beta vaults endpoints. The `vault_id` path parameter is a string that identifies the vault to create the credential in, so the vault is chosen in the URL and not in the body.

The endpoint has three optional headers: `anthropic-version`, `anthropic-beta` and `anthropic-workspace-id`. The JSON body carries the required `auth` object, which holds the credential's authentication configuration:

```
POST /v1/vaults/{vault_id}/credentials

{
  "auth": {
    "type": "static_bearer",
    "token": "YOUR_TOKEN",
    "mcp_server_url": "https://mcp.example.com"
  }
}
```